**Q: I'm fairly sure we never touch history. What sorts of edits does prefix_diff.py actually turn up?**

Often indirect ones. The script diffs consecutive Claude API request bodies for preserved thinking, under which Claude Fable 5.1/5.2, Mythos 5.1/5.2, Opus 5.5+, Sonnet 5.5+ and Haiku 5.5 tie each thinking block to the system prompt, tools and messages preceding it. Its attribution lines can expose a timestamp appended to the system prompt, today's date rendered into a tool description, a reminder block stripped from an earlier user message, and earlier messages dropped outright. The last three look like this:

```text
tools: lookup_order description changed at char 23: "...order by id." -> "...order by id. Today is 2026-09-02."
messages[2] (user) content[1] (text) removed: {"text":"<reminder>Answer in one sentenc...
messages[1..2] removed (assistant, user)
```